**Requiring user approval for every site**

An admin of Claude Desktop on third-party (3P) can make Claude ask the user about each site it reaches through the Claude in Chrome extension, at the price of losing the safety classifier's review of Claude's actions on a site. The approach rules out the two modes that skip the question. On the **Capabilities** page, and in every permission policy that sets these values, switch **Disable bypass permissions mode** on and **Allow Auto mode** off.